**How a Zoom app subscribes to events**

Subscribing to events in the Zoom Apps SDK follows a fixed order: import, configure, listen. The import pulls `zoomSdk` from the `@zoom/appssdk` package. Configuration is an awaited call that names the wanted events under `capabilities` and, in the Zoom plugin's events reference, sets `version` to `'0.16'`. Once that call succeeds, each event gets a handler through `zoomSdk.addEventListener`.

```javascript
import zoomSdk from '@zoom/appssdk';

await zoomSdk.config({
  capabilities: ['onMeeting', 'onParticipantChange', 'onAuthorized', ...],
  version: '0.16'
});

zoomSdk.addEventListener('onParticipantChange', (event) => {
  const { participants, action } = event;
});
```